A grant-writing assistant built on Claude wraps each nonprofit's draft in coaching instructions. When a foundation asks to host the safety data in its own cloud storage, the developer worries that those instructions will sit there as plain files and considers scrambling them by hand.

Enterprise Frontier Safeguards (EFS) on Claude Platform already encrypts the stored copy. The developer's prompts and instructions from the foundation's traffic go into the foundation's bucket as Sealed Safety Data, which the foundation's team can't read. That doesn't hide everything. The same bucket holds Transcripts, which are readable copies of prompts and responses, and Safety Cases. The team can read both, and they show part of that text. Text the developer adds to user messages appears in Transcripts, for example. To keep the coaching instructions from the foundation, the developer should hold the bucket instead.